An evening given to a bid with a 5% chance of winning is taken away from a bid with a 40% chance. On that reasoning, pursuing too many solicitations costs a small organization more than pursuing too few, so preparation hours should be set against realistic odds before work starts. The argument is made in the go/no-go reference that Anthropic's Small Business plugin includes with its grant-rfp-writer skill.